**How the "Ship Your First Managed Agent" workshop is driven**

"Ship Your First Managed Agent" is a workshop sample in the ship-your-first-managed-agent directory of Anthropic's GitHub repository anthropics/cwc-workshops. It teaches Claude Managed Agents with a clear division of labour: a coding agent writes all the code, while the learner pastes one prompt per part and then talks to the agent that was built. The coding agent's instructions are in the directory's AGENTS.md file.

Learners phrase requests in their own words, so AGENTS.md tells the coding agent to match intent rather than wording:

| Learner says something like | Coding agent does |
|---|---|
| "get the agent online", "start" | Part 1 |
| "give it a team of investigators", "add multiagent" | Part 2 |
| "give it memory" | Part 3 |
| "let it write a postmortem PDF" | Part 4 |
| "next" | The lowest-numbered part that is still a stub |

A stub is a placeholder function that raises `NotImplementedError`. The pace is one part per request, in order, followed by a stop. When an earlier part is still a stub, the coding agent does that part first and says so. Only an explicit request for all of it, such as "build everything", lifts the one-part limit.

Later stubs are left raising `NotImplementedError` because the dashboard uses them to show which parts are on. The dashboard starts with this command, and the status appears in its chat panel:

```
streamlit run app.py
```

The log that goes with the workshop is mounted in the agent's container at `/mnt/session/uploads/app.log`.